An application that plans to run a Claude model at effort `max` can confirm that this specific level is available, apart from the broader question of whether the model supports effort at all. The Claude Models API answers both. Levels `low`, `medium`, `high` and `max` each carry a `supported` flag, so the top level is checked at `capabilities.effort.max.supported`, while the general flag is `capabilities.effort.supported`. In the Anthropic Python SDK:

```python
m = client.models.retrieve("claude-opus-4-8")
if caps := m.capabilities:
    has_low = caps.effort.low.supported
    has_max = caps.effort.max.supported
```